**One route to self-sized reasoning on three platforms**

To have Claude choose its reasoning depth for each request on either Microsoft Foundry hosting option (Anthropic or Azure), or on Claude Models on Google Cloud (Google managed), a developer has a single API to call. Managed Agents is not part of adaptive thinking's availability on those three platforms. The one that is available is the Messages API, where the feature is on by default. Where a model has it off by default, `thinking` takes this value:

```json
{"type": "adaptive"}
```